**I'm iterating on a Claude prompt against an eval. I built the train set from the worst-scoring cases, and I have 25 cases with 2 reps each. Any red flags?**

There are potentially two, and both rank as high severity because they are likely to make the numbers actively misleading.

A split selected by score is the first. Low-scoring cases "improve" on a re-run by chance alone, and fixes target the tail of the population. Draw the split at random, stratified by `tags[0]`.

The second is a noise floor larger than the effect you seek. The noise floor is the half-width of the paired-difference 95% CI, roughly `1/sqrt(n·R)` for a pass rate with n cases and R reps. Your 25 × 2 gives about ±14 points, so a smaller improvement is below the eval's resolution.